The cookbook-audit style guide in anthropics/claude-cookbooks tells notebook authors to use `%%capture` when installing with pip, because the install output printed to the Jupyter stdout can be very noisy. Its good example puts every package on one install line:

```python
%%capture
%pip install -U anthropic scikit-learn voyageai
```

The guide's bad example has no `%%capture` and gives each package its own `%pip install` line.